**My admin key works everywhere except service accounts**

*I thought an `sk-ant-admin` key unlocked the whole Admin API. It lists members and workspaces fine, but the service account endpoint rejects it. Is my key broken?*

Your key is probably fine. An Admin API key covers most endpoints of Claude's Admin API, but service accounts, federation issuers and federation rules are OAuth-only. They reject API keys and require an `org:admin` OAuth token, sent as `authorization: Bearer`. The affected paths are `/v1/organizations/service_accounts`, `/v1/organizations/federation_issuers` and `/v1/organizations/federation_rules`.

The SDKs and the `ant` CLI read that token from `ANTHROPIC_AUTH_TOKEN`. When `ANTHROPIC_API_KEY` is set too, they use the API key, so unset it for these calls. Putting an API key in the bearer header doesn't help, because these endpoints need the OAuth token itself.